Tomás joined a small architecture firm and heard that colleagues at his previous job now ask Claude questions straight from Slack. He types `@Claude` in his new team's channel. The suggestion list shows two coworkers named Claudia and nothing else, and he wonders whether he is spelling something wrong.

His spelling is fine. Claude Tag, which is Claude in Slack, depends on the Claude app being installed in the Slack workspace. When it is installed, typing `@Claude` shows **Claude** with an **APP** badge beside the name. If that entry does not appear, the app is missing from the workspace. The fix is to ask the firm's Slack admin to install the Claude app. This differs from a mention that sends but gets no reply, which is a matter for the Claude organization admin.